**Q: On Windows, does Claude Code still reach for Bash first even when I've enabled the PowerShell tool? Also, my PowerShell 7 came from the Microsoft Store and isn't a standard install.**

Both points changed in Claude Code 2.1.126 (May 1, 2026). With that release, Claude began treating PowerShell as the primary shell on Windows instead of defaulting to Bash. The condition is that the PowerShell tool is enabled, which it is in your case.

The release also widened detection of PowerShell 7. Claude Code began finding it when it was installed through the Microsoft Store, through an MSI that left it off PATH, or as a .NET global tool. Your Store installation is one of those three. Run `claude --version` to confirm that you have 2.1.126 or later.